**The update to our Claude Tag Bundle succeeded, but Claude now reaches a repository nobody meant to grant. What happened?**

Check whether you sent an old name. Say `acme/billing` was renamed `acme/billing-old` and a different repository then became `acme/billing`. The Claude Tag API (beta, Claude Enterprise only) normally refuses a former name, but it accepts one in certain cases when something else has taken it. An accepted request does two things. It grants access to whatever holds the name now, and it removes the renamed repository if your list left it out. The same applies to a renamed GitHub organization whose former name another connected organization took. Get Bundle Repositories returns current GitHub names, so read it before you send a saved list.